Review requests is where Claude Enterprise admins see users' requests for more spend, and its count helps show whether the amounts for a pooled group budget (a shared monthly amount, in beta) are right. If users keep requesting more, raise the member monthly limit, which is the per-person cap. Pool usage is another signal: if a pooled budget is 75% used before the 20th of the month, consider raising it by 50%.